Prose answers aren't always what a developer wants from an agent; sometimes the output needs to be JSON that a program can read. Anthropic's Agent SDK workshop repository, anthropics/agent-sdk-workshop, addresses this need among the follow-on recipes offered to people who finish early or continue afterward. For machine-readable JSON in place of prose, the recipe to start from is `extend/structured-output.md`.